**Disclaimers for legal summaries generated with Claude**

*Our evaluation scores look good. Do we still need some kind of notice on the summaries we deliver?*

Include one. Errors in a legal summary could lead to legal liability for your organization or for your clients, so you should understand the legal implications of such errors before deploying a summarization solution built on the Claude API.

In production, provide disclaimers or legal notices that make two points clear: the summaries are generated by AI, and they should be reviewed by legal professionals. If your application shows a Claude-generated summary of a sublease agreement, for instance, a notice presented with it can state both the AI origin and the need for professional review.